**Q: `s3_mount_error` on every sandbox start. Bedrock agent with skills in S3. Cause?**

Check the runtime that the session uses. For Claude Managed Agents on Amazon Bedrock (beta), an `s3_mount` entry in an agent's `skills` mounts an S3 folder of skills into the sandbox, and it places two conditions on the session's `environment_id`. First, it must name an AgentCore Runtime on platform version V2, or an endpoint of one. Second, that runtime's image must be able to mount S3 folders.

When these conditions aren't met, either the create-session request fails with a 400 error or every start of the sandbox fails with `s3_mount_error`. The Claude Managed Agents for Amazon Bedrock guide shows how to build an image that can mount S3 folders.